Beatriz, a marketing operations specialist, tries to prepare a campaign channel for Claude and gets a 404 back. The channel exists, so she cannot see what went wrong.

The call she made is the Claude beta API's Set Up Slack Channel endpoint for Claude Tag:

```
POST /v1/organizations/claude_tag/slack_channels
```

Before a channel is set up, Claude's Slack app asks Slack to confirm three things: the channel is in the workspace, it is not archived, and it is visible to the app. A channel that fails this confirmation returns 404. Beatriz therefore checks each condition in turn, looking at whether the channel belongs to that workspace, whether someone archived it after the last campaign, and whether Claude's Slack app can see it.